A finance lead at an online tutoring company has been asked to forecast next quarter's video costs. The product runs on Zoom's developer SDKs, and nobody on her team has written down how call time turns into billable usage.

The Zoom plugin for Claude, kept under `partner-built/zoom-plugin` in the `anthropics/knowledge-work-plugins` GitHub repository, has a guide for this. Its general skill includes a use case titled "Minutes Calculation for Billing", stored at `skills/general/use-cases/minutes-calculation.md`. The guide covers how to track and calculate usage minutes for two kinds of call: Zoom Video SDK sessions and Zoom Meeting SDK meetings. Its stated purposes are accurate billing projections, cost management and cost optimization. It sets out the billing unit for each SDK and gives sample code for tracking Video SDK usage, which her developers can use to produce the minute counts behind the forecast.